**Getting a typed object back from Claude in Python**

Code that reads model output often fills up with regular expressions, handlers for JSON decode errors and `isinstance` guards. None of that is needed when the response is guaranteed to match a schema and comes back already typed. In the Anthropic Python SDK this is structured outputs: define a Pydantic model and hand it to `client.messages.parse()`.

```python
import anthropic
from pydantic import BaseModel

class Entity(BaseModel):
    name: str
    description: str

client = anthropic.Anthropic()
response = client.messages.parse(
    model="claude-haiku-5-5",
    max_tokens=4096,
    messages=[{"role": "user", "content": "Name and describe the main entity: NASA led the Apollo program."}],
    output_format=Entity,
)
entity = response.parsed_output
```